After a shell command fails in Claude Code with Bash sandboxing on, Claude may want to try it without the sandbox's limits, and your permissions decide whether that is allowed. Auto mode, `bypassPermissions` mode, and a matching allow rule can each grant the request without showing you anything. Under the Manual permission mode, you are prompted instead; in a terminal, you can recognize this prompt because its title contains the word **unsandboxed**.